Lucia manages a small hotel and has just saved a Claude skill, a playbook she created through conversation that teaches Claude how she replies to guest reviews. She cannot tell whether Claude is using it or simply writing a generic reply.

To test a new skill, she describes a task that it should address, for instance by pasting a review and asking for a response. She then checks two things. First, she opens the steps Claude took and looks for one that loads the skill, which shows that Claude recognized the situation. Second, she checks whether the reply is the outcome she expected. If something is off, perhaps a missing sign-off or the wrong tone, she asks Claude to update the skill with the changes she wants. She repeats this process until the skill works effectively.